A marina sends sailors a morning weather briefing written with the Claude API. After speed testing, two setups finish so close that the chosen timing test cannot separate them, and their quality scores are equal too. One is cheaper per briefing; the other changes less of today's code. The developer favours the smaller edit.

Rule 5 of a measured latency search (many latency changes compared on an eval) settles it in a fixed order. Configurations are tied when rule 4's test for a difference in seconds cannot tell them apart. Among tied configurations, higher quality wins first, lower cost second, and fewer changes from the baseline, the current setup, third. With quality level, cost decides, so the cheaper setup is chosen. The count of changes would matter only if quality and cost both failed to split them.